**Letting every Claude Science chat on a Linux machine edit files**

To stop approving file changes chat by chat on a Linux machine connected to Claude Science with remote control, you can let all chats on it modify most of your folders with no further prompts. The cost is real: code can alter or delete files irreversibly, or plant a file that runs later under your account outside the sandbox. You grant this by accepting Claude's offer to move **File access** from **Read-only** to **Read and write**. Asking Claude to return it to **Read-only** revokes it, although any code still running keeps its ability to change files until it ends.